"Action required" is the state in which a workflow run waits, with no jobs, when its pull request was opened with the GitHub Actions token; it stays there until someone approves it. This affects the stacked fix pull request of the pull request review crew (`pr-review-crew`, anthropics/claude-quickstarts). That pull request shows no checks until a person approves the run, pushes to the pull request, or closes and reopens it.